**Field guide: three values to read on a Files API file**

Every file in the Claude Files API has metadata, which the Python SDK fetches like this:

```python
file = client.files.retrieve_metadata(file_id)
print(file)
```

**`file_id`** identifies the file in later requests. For an upload, it is the `id` in the upload response. For a file that a skill or the code execution tool generated, it arrives in the Messages response that created the file, inside the `bash_code_execution_tool_result` content block.

**`downloadable`** says whether the content can be fetched. It is `true` for output from skills and the code execution tool, and those files can be saved locally:

```python
file_content = client.files.download(file_id)
file_content.write_to_file("downloaded_file.txt")
```

The SDK call corresponds to `GET /v1/files/{file_id}/content`. Your own uploads never qualify: a download attempt on one is rejected with a 400 error, so keep a local copy of anything you may need back.

**`expires_at`** is an RFC 3339 timestamp for when the file expires, or `null` if it was uploaded with no expiration. It derives from the `expires_in_seconds` form field sent at upload, a whole number of seconds no lower than 3,600 (1 hour) and no higher than 7,776,000 (90 days). Once the upload completes, the expiration is fixed.

If `expires_at` is missing altogether rather than `null`, check whether the request carries the `files-api-2025-04-14` beta header. File objects omit the field under that header and always include it otherwise. The same header affects uploads: with it, the file part must declare a `Content-Type`; without it, the declaration is optional and the type is detected when you leave it out.